The finance director of a Manchester software firm, Callum, has to tell staff to preserve records for a dispute. He is not a lawyer, has not spoken to one, and does not know what to bring or whom to call.

When a non-lawyer answers that no attorney has reviewed the legal hold, the `legal-hold` skill in the `litigation-legal` plugin of Anthropic's anthropics/claude-for-legal repository generates a 1-page brief to take to one. It covers the matter and trigger, the proposed scope and custodians (the people holding relevant material), the forum-specific preservation rule researched, known exposure for spoliation (lost or destroyed evidence), what could go wrong (too broad or too narrow), and what to ask the attorney.

For finding a lawyer, the skill calls the professional regulator's referral service the fastest starting point. For Callum in England & Wales that means the SRA/Bar Standards Board; in the US it is the state bar.